**The `bash_code_execution_tool_result` block and Skill files**

`bash_code_execution_tool_result` is the content block in a Claude Messages API response that contains the files generated by an Agent Skill. The name reflects how Skills run: the code execution tool executes a Skill's code through its Bash sub-tool. Inside the block, generated files appear as `bash_code_execution_output` items, from which the file ID is read. Both names are result types returned by current code execution tool versions, so parsing code written against them targets those current versions.